**I've been poking around the Zoom Accounts API and I can create a role fine, but how do I put people into it, take them out again, or see who's in there?**

Membership has its own paths under `/roles/{roleId}/members`. `POST /roles/{roleId}/members` assigns a role (operation ID `AddRoleMembers`), and `GET` on that same path lists the members in a role (`roleMembers`). Removal needs the member's ID as well: `DELETE /roles/{roleId}/members/{memberId}` unassigns a role, under the operation ID `roleMemberDelete`.

```
GET    /roles/{roleId}/members
POST   /roles/{roleId}/members
DELETE /roles/{roleId}/members/{memberId}
```

Prefix each path with the base URL `https://api.zoom.us/v2`. The Accounts reference of the Zoom plugin's rest-api skill, in Anthropic's knowledge-work-plugins repository, groups all three under the Roles tag.